A car dealership group's developer is tempted to skip login on the service-booking tool server, reasoning that the private link from Claude is already encrypted.

That link is an MCP tunnel on Claude Platform, in research preview on the Claude API, and it relies on three independent layers, each against a different threat:

- **Outer mTLS** between Anthropic and the transport provider (Cloudflare), with IP validation, protects against unauthorized clients reaching the tunnel.
- **Inner TLS** from Anthropic's back end to the proxy, the routing component in the dealership's network, protects against payload inspection by the transport provider or any network intermediary.
- **OAuth on each Model Context Protocol (MCP) server** protects against unauthorized use of MCP tools by authenticated tunnel traffic.

Skipping login removes the third layer. Configuring OAuth on each MCP server is the dealership's responsibility.